The `assertion` field of `POST /v1/oauth/token` carries the identity provider's JWT in Claude Platform's Workload Identity Federation. That JWT may be at most 16 KiB. Three claims are required: `sub` must be present, `iat` must be present and not in the future, and `exp` must be present and in the future. To allow for clock skew, Anthropic applies a 30-second leeway to `exp`, `nbf` and `iat`.